**Reading a 404 for a model on Google Cloud**

When a request names a model and comes back with HTTP 404, one cause is that your Anthropic organization lacks access to that model. Claude Models on Google Cloud (Anthropic managed) reports this case as a `not_found_error`. The fix is not a Google-specific spelling of the ID, because model IDs on this offering are identical to those on the Claude API, such as `claude-sonnet-5-6` for Claude Sonnet 5.6. Deprecation timing carries over too, since the Claude API's lifecycle schedule governs these models.